`settings_still_on` is a `failureCode` value returned by `claude plugin uninstall --json` in Claude Code. It means Claude Code couldn't confirm that the scope's settings no longer switch the plugin on, so the plugin stays installed with everything it saved. In the human-readable output, the `Failed to uninstall plugin` line continues with text like `"formatter" was not uninstalled:` and names a settings file. The settings check requires Claude Code v2.1.282 or later.